The `@zoom/meetingsdk-react-native` wrapper does not remove the need for native setup. The `zoom-meeting-sdk-react-native` skill in the partner-built Zoom plugin (anthropics/knowledge-work-plugins) states: "You still need native iOS/Android Meeting SDK dependencies configured." On iOS, setup involves the Podfile and optional ReplayKit/app group fields, covered in `references/ios-setup.md`. On Android, it involves a Gradle dependency and options mapping, covered in `references/android-setup.md`.